A language school's developer is designing a side panel for a Linux classroom app. It should display typed messages, live captions with their language, and the phone details for students who call in. She needs the objects that hold this information. The Zoom Video SDK for Linux groups them as session and message classes, according to the API reference in the Zoom plugin for Claude.

A typed message is an `IZoomVideoSDKChatMessage`. Live transcription has two classes: `ILiveTranscriptionLanguage` stands for a transcription language, and `ILiveTranscriptionMessageInfo` stands for a transcription message. Telephone details also have two: `IZoomVideoSDKSessionDialInNumberInfo` holds dial-in info, and `IZoomVideoSDKPhoneSupportCountryInfo` holds phone country info.

Her chat list draws on the first class, her caption area on the two `ILiveTranscription` classes, and her call-in box on the last two.